**Who do I need in the room to set up Enterprise Frontier Safeguards on Google Cloud?**

*I'm coordinating our rollout on Claude Models on Google Cloud (Anthropic managed). Which roles do what?*

Three roles are involved in Enterprise Frontier Safeguards (EFS), a beta feature:

- **A cloud admin** runs a setup file that comes from the Claude Console. That file creates the Google Cloud Storage bucket and a key, and it grants Anthropic access.
- **An Organization Admin** works inside the Claude Console. This person connects the bucket, enables EFS workspace by workspace, and attaches a key where one is used.
- **Your reviewers** come in after setup, and their job is to review Safety Cases.

The first two roles get EFS running, and the reviewers handle the work that follows.